A theatre company streams script readings and wants the actors' video tiles lined up in cast order. The volunteer who maintains its meeting app shares C++ code across platforms and needs to know whether the tile-arranging code can go everywhere.

The Zoom Meeting SDK's `ISetVideoOrderHelper` batch-sets the video order in gallery view, which is useful for arranging participant videos in a specific layout. It is Windows-only. For that reason the example in the Zoom plugin's Windows Meeting SDK guide wraps `GetSetVideoOrderHelper()` and every use of the helper in `#if defined(WIN32)` guards, and it checks the returned pointer for null before going on:

```cpp
#if defined(WIN32)
IMeetingVideoController* videoCtrl = meetingService->GetMeetingVideoController();
if (!videoCtrl) return;

ISetVideoOrderHelper* orderHelper = videoCtrl->GetSetVideoOrderHelper();
if (!orderHelper) return;
#endif
```

The volunteer should put her later calls on `orderHelper` inside the same kind of guard.